A solar installer's operations team has one Kubernetes connector between Claude and its quoting tool. A developer is adding a second for the crew-scheduling tool, and his terminal is still open in the folder that holds the first one's settings.

For an additional Helm install of the Claude Enterprise MCP tunnel stack, he should move to a new directory before starting. Working there lets the existing install keep its own `values.yaml` and `rendered.yaml`.

Since the first install is named `mcp-tunnel`, the second needs its own name, such as `mcp-tunnel-3`; reusing the old one can replace the running stack. He uses `mcp-tunnel-3` for both the Helm release and the namespace. The Secret that holds the certificates takes that same name. Whatever name he chooses should still contain `mcp-tunnel`, so that the documented commands find the resources.